**Scale tier: what actually happens as we cross the monthly cap?**

*Writing an on-call runbook for Claude Models on Google Cloud (Anthropic managed). I need the sequence of events and our options.*

Start, Build, and Scale each have a monthly spend cap, and reaching it pauses your organization's API usage until the next month. The pause may lag the real crossing point. Recent usage can take a few hours to be counted, so requests may go on succeeding past the cap, and you're billed for them.

To raise the cap or get access back before the month ends, request higher limits. Use the form on the Claude Console's **Rate limits** page and mention the spend cap there. Organizations with HIPAA readiness, zero data retention, or customer-managed encryption keys contact their Anthropic account representative or sales instead.